**Do plus-addresses work on a Linked billing test user list, and how many people fit?**

*I entered `name+test@example.com` for a tester whose Claude account is `name@example.com`. Same person, so it should match, right?*

It won't match. On a Linked billing app's **Test users** list, each entry has to be exactly the address on the person's Claude account, and `name+test@example.com` counts as a different address from `name@example.com`. Enter the account's own address. Letter case is the one difference that's ignored, so capitalizing a letter has no effect on the match. As for size, the list has room for up to 10 people, and each app has its own list. Linked billing is a beta feature of Claude Platform OAuth.